**The risk of a wildcard on a vault credential**

A real vendor key could be swapped into a request to an unintended host if a Claude Managed Agents vault credential allowed hosts by wildcard, because the credential's allowlist decides where substitution happens. Naming each host exactly avoids that. Anthropic's road trip planner quickstart (`managed-agents/roadtrip-planner`) follows this practice, writing exact hosts into `networking.allowed_hosts` on the credential and on the environment alike.